**Outline of AI Fluency for Scientists?**

AI Fluency for Scientists, the beta course on Claude Academy, is organized into six sections, in this order:

1. Lay the groundwork
2. Give AI the context and goals it needs
3. Build good habits for working with AI
4. Learn to work agentically
5. Find the edge of Claude's evolving capabilities
6. Set benchmarks for the progress that matters to you

The sequence starts with planning how to collaborate with an AI and what to share with it, and it finishes with building your own benchmark for judging new models against your work.